**Q: I've written plenty of initiation notes. How does Anthropic's initiating-coverage skill structure catalysts and risks around the price target?**

The recommendation template in Step 6 of the Task 3 workflow (anthropics/financial-services, equity-research plugin) lists key investment catalysts, each with its timing and supporting points. One made-up example is a new product launch dated Q2 2025, expected to drive 15-20% revenue acceleration. Key risks to the price target follow, split into downside and upside risks. Every risk carries a probability of low, medium or high and an estimated percentage impact. Sample entries include competitive pressure (high probability, -15% impact) on the downside and an M&A bid (low probability, +35% impact) on the upside.